**We want Claude to log and update contract obligations through Ironclad Contracts. My understanding is that this needs an extra Ironclad add-on. Correct?**

That's right. The Obligation Management tools in the Ironclad Contracts plugin require Ironclad's Obligations add-on. With that add-on, you can create, read, list and update contractual obligations that are tied to Ironclad records. The obligation details covered are type, name, description, status and owner, so Claude could, for instance, update an obligation's status or owner. Access to these tools follows the same repository-record permissions as the Ironclad product itself, which means the permissions that govern repository records in Ironclad also apply when you work with obligations through Claude.